**How roadmap-update learns the current state**

The roadmap-update skill in Anthropic's Product Management plugin begins in one of two ways. If a project tracker is connected, it tells Claude to pull current roadmap items with their statuses, assignees and dates, to identify items that are overdue, at risk or recently completed, and to surface items without clear owners or dates. If no project management tool is connected, Claude is to ask the user to describe, paste or upload the roadmap and to accept any format: list, table, spreadsheet, screenshot or prose description.